An associate has one afternoon to go through a draft AI usage policy before a committee meeting. Her worry is that a real decision, such as which tool is allowed, could be buried in smooth boilerplate and slip past her.

If the draft came from the policy-starter skill (ai-governance-legal plugin, Anthropic's claude-for-legal repository), those decisions should be marked. The skill tells Claude to put a `[review]` flag on every choice point and judgment call. It spells out what counts: every threshold, every named tool, every disclosure trigger and every enforcement consequence is a `[review]` line. Claude is also told to add `[review]` open questions at the bottom of each drafted section.

The reason is that the output is a draft an attorney reviews and adopts. She can work through the `[review]` lines in each section, then the questions beneath it.